Working prototypes arrived faster than engineers could review them once people who were not developers started using Claude agents. Turning ideas into product that had passed review and met compliance became the hard part. Anthropic's case study places this early bottleneck at etoro, the trading and investing platform, and traces it to January, when CEO Yoni Assia started running a fleet of Claude agents that non-developers also used.